When a household's accounts are held away or spread across several custodians, no single custodian shows the full picture of how they are titled. To see consolidated titling across those accounts, the estate-and-tax-brief skill in Anthropic's Claude for Financial Advisors plugin reads the household's portfolio platform during Step 4. Orion Connect and Addepar are the examples it names for that role.